`broken-link-checker` is a component of the Broken Link Checker plugin in the Claude marketplace. Its description says to use it before checking a website or a page for broken links, dead links, 404 errors or missing images. The example occasions it gives are after a move or a relaunch, or when a visitor or a search tool reported dead links.